**Where does Diffit show up for Claude users, and how does it describe itself?**

Diffit has a listing in the plugins section of the Claude marketplace on claude.com, at https://claude.com/marketplace/plugins/diffit. The tagline under its name reads "Quality, classroom-ready resources for anything." That line is the listing's own summary of the plugin, and the description beneath it fills in the scope: supplemental resources and differentiation support for any topic, skill or standard. The page also carries an "Add to Claude" link, which opens in a new tab, and a short list of the plugin's tools.